# Comparing `settings`, `settingSources` and `settingsDelivery` in the TypeScript Agent SDK

Three similarly named options in the Claude Agent SDK for TypeScript answer three different questions.

| Option | Question it answers | Default |
|---|---|---|
| `settings` | What values does my code supply? | `undefined` |
| `settingSources` | Which filesystem settings load? | CLI defaults (all sources) |
| `settingsDelivery` | How do inline values reach Claude Code? | `'argv'` |

`settings` is the content. It can be a settings object written inline, a file path, or a JSON string, and it populates the flag-settings layer in Claude Code's settings precedence order. To alter those values while a session runs, use `applyFlagSettings()`.

`settingSources` is the filter for settings on disk. An empty array switches off the user, project, and local levels. It has two limits. Endpoint-managed policy still loads, and a session that authenticates with an organization credential on an eligible configuration still fetches server-managed settings.

`settingsDelivery` is the transport, and it covers both inline `settings` and `sandbox`, the option that configures sandbox behavior programmatically. With `'argv'` they travel as a command-line argument. With `'initialize'` they are sent over stdin. The option itself needs Agent SDK v0.3.345 or later, and `'initialize'` also needs Claude Code v2.1.327 or later.

A fourth option decides how the receiving process gets started. `spawnClaudeCodeProcess` takes a custom function, `(options: SpawnOptions) => SpawnedProcess`, that spawns the Claude Code process, and it is the way to run Claude Code in a VM, a container, or a remote environment. If that function launches a separately installed Claude Code, compare its version with v2.1.327 before choosing `'initialize'`.